**My plugin's commands aren't showing up, and the debug log says "No commands found." The folder is definitely there. What's wrong?**

Claude Code found the directory that your plugin manifest's `commands` path points to, but found nothing usable inside it. The full log line reads:

```text
Warning: No commands found in plugin <name> custom directory: <path>. Expected .md files or SKILL.md in subdirectories.
```

An existing folder isn't enough. It needs `.md` command files, or a subdirectory containing a `SKILL.md`. You have two ways to clear the warning: put the command files in that directory, or, if the plugin doesn't need it, delete the path from `commands` in the manifest (`.claude-plugin/plugin.json`).